**What can I pass as `file` when uploading through the Claude Python client?**

The Anthropic Python SDK takes three forms for request parameters that correspond to file uploads. The first is a `PathLike` object, such as `pathlib.Path`. The second is a tuple ordered `(filename, content, content_type)`. The third is a `BinaryIO` file-like object. Here are the first two with `client.files.upload()`:

```python
from pathlib import Path
from anthropic import Anthropic

client = Anthropic()

# A path on disk
client.files.upload(
    file=Path("/path/to/file"),
)

# Raw bytes, with a filename and a content type
client.files.upload(
    file=("file.txt", b"my bytes", "text/plain"),
)
```

A `Path` suits a file that is already on disk, the tuple suits bytes you hold along with a name and type, and `BinaryIO` covers a binary file object you have open.